Mirela maintains shell scripts for a small logistics company. One of them asks Claude Code about an invoice parser, and every follow-up call pastes the earlier question and answer back into the prompt by hand. She wants the second call to pick up where the first stopped.

Claude Code's non-interactive mode, started with `claude -p`, has two flags for this. `--continue` carries on the most recent conversation. `--resume`, given a session ID, carries on one specific conversation.

```bash
claude -p "Explain the rounding logic" --continue
claude -p "Explain the rounding logic" --resume "$session_id"
```

The first line fits when the conversation Mirela wants is the last one she ran. The second fits when she has stored an ID in the shell variable `session_id` and needs that exact conversation. On Claude Code v2.1.257 or later, `--continue` opens a finished background session but not one that is still running.